`instructions`, when sent in a Claude Tag Bundle update, becomes the Bundle's entire instruction text. The earlier wording is replaced, with nothing appended, and an empty string clears it. A Bundle is a named set of access for Claude in Slack, managed through the Claude Tag API (beta, Claude Enterprise organizations only). This Python SDK call clears the text:

```python
client = anthropic.Anthropic()

bundle = client.beta.organization.claude_tag.bundles.update(
    "capp_011CZkZjLP1cWxj5EtMmdgbq",
    instructions="",
)
```

Replacement text must follow the rules for Bundle instructions, and only sessions that start after the update get it.